Telling the agent to remember that you prefer one-line bullets over full sentences, then running it a second time, is one way to exercise the executive-support agent in anthropics/agent-sdk-workshop. You can also type "Prep me for the Ironvane Freight Systems call on Thursday.", "Draft a follow-up email to Morgan Lee after the Ironvane call assuming it went well." or "What's the hardest board question I'll get tomorrow and what's my answer?" All four are the suggested test prompts of the Chief of Staff Agent breakout.